**No AWS profile name set: what do SSH sessions in Claude Desktop on 3P use?**

*We never set a profile name, so SSH Code sessions will just pick up my default profile from `~/.aws` on the server, right?*

That's only half right. When the key `inferenceBedrockProfile` ("AWS profile name") is unset in Claude Desktop on 3P, Code sessions over SSH do use the AWS profile called `default`. They never take it from `~/.aws`, however. With that folder, the sessions need a launcher.

The folder is controlled by `inferenceBedrockAwsDir` ("AWS config directory"), which defaults to `~/.aws` when no bearer token is set. Leaving both keys unset without a bearer token puts you in exactly the case where a launcher is needed.